Generic answers from an AI usually trace back to missing context about the person's work. The remedy has two pieces: knowing what the AI must be told to be helpful, and keeping that information in place from one session to the next. Scientists can learn both in "Give AI the context and goals it needs", a part of Claude Academy's AI Fluency for Scientists (beta) course.